**Confirm now, execute later: paused custom tools in Rust**

Saying yes to a custom tool call and running it are two separate steps in Claude Managed Agents (beta). For an `AgentCustomToolUse` event marked `Ask`, the Rust client decides, sends `user_tool_confirmation` and parks an allowed call under its ID without executing anything. Execution waits until the server returns a `UserToolConfirmation` event that has the same `tool_use_id` and a `result` of `Allow`. The decision comes from a person or your rule, with denial when nobody watches.

```rust
// Permission = BetaManagedAgentsAgentEvaluatedPermission
// approve is your function; confirm sends user_tool_confirmation
Some(Permission::Ask) => {
    let allowed = approve(&call.name, &call.input);
    confirm(&call.id, allowed).await?;
    if allowed {
        approved.insert(call.id.clone(), call);
    }
}
```